The sales enablement lead at a software company, Dana, wants eighty account managers to use an internal plugin in claude.ai chat and Cowork. The plugin lives in the company's GitLab, none of the account managers has a login there, and she dreads requesting eighty of them.

She can skip that request. On a Team or Enterprise plan, rolling the plugin out through organization settings on claude.ai requires no repository access from members. Organization sync is what reads the repository, and it does so over the GitHub or GitLab connection that belongs to the organization. Members simply receive the plugin on their claude.ai accounts. The repository is added under **Organization settings > Plugins & skills** (or **Plugins** where **Policy** is its own page), and it has to satisfy organization sync's rules on repository visibility and plugin source types.